Late on a Friday, a developer pushed an urgent fix straight into the live billing system. On Monday the engineering manager asks what paperwork the finance auditors expect for this fix and for ordinary releases.

The audit-support skill, which Anthropic's finance plugin uses for SOX 404 support, covers this under change management, one group of IT general controls over the IT environment. For the Friday fix, the relevant control is emergency change procedures: the change is documented and approved post-implementation.

Ordinary releases follow the other controls. Change requests are documented and approved before implementation. Changes are tested in a non-production environment before promotion. Development and production environments are kept separate. Changes receive review and post-implementation validation. These controls matter because the skill's testing approach for automated controls depends on change management being effective, and a control is re-tested if its system changed.